An `ant auth login` sign-in, created with the `ant` CLI, can supply credentials to the `anthropic` Ruby gem, the SDK for the Claude API. Through at least gem version 2.22.0, the client reads that sign-in but never renews it. The command `ant auth status` reports an `expires` time, and after that moment the gem's calls fail with a 401.

```bash
ant auth status
```